**A seven-day feedback block on any Claude Code plan**

Even a Pro or Max user can be told that a Claude Code feedback command is "disabled by your organization's policy", because one trigger applies to all plans. When the feedback service turns down a report, for instance with `Couldn't send feedback: Feedback has not been enabled for your organization.`, the message can appear on that machine for the next seven days (this behavior began in v2.1.319). Wait out the period, then submit another report to test whether the refusal still stands. The commands affected by an earlier refusal are `/feedback` and `/bug`.